**Sending feedback about the TRES plugin**

A user of the TRES Finance plugin for Claude Code may want to report a bug, ask for a feature, suggest an improvement to a skill, propose a new skill, flag a problem with the TRES MCP, describe workflow friction or simply say that something worked well. One skill handles all of these, walking the user toward feedback that is clear enough to act on. That skill is `tres-request-skill-update`.